**Whose name is on a pull request requested from Slack**

An engineer who asks `@Claude` in Slack to update some docs will later find a draft pull request waiting in the normal review queue, alongside those from teammates. Its author is Claude's own GitHub identity, not the engineer who asked. That identity is the Claude GitHub App, which authors everything Claude Tag opens on GitHub, and its pull requests arrive for review like all the others.